To read the pixel data of a video frame in a Windows application on the Zoom Video SDK, code calls `GetYBuffer()`, `GetUBuffer()` and `GetVBuffer()` on a `YUVRawDataI420` object. That object is handed over, one frame at a time, through the callback `onRawDataFrameReceived(YUVRawDataI420*)`. The callback in turn depends on an earlier step, in which the application calls `GetVideoPipe()` followed by `subscribe(resolution, delegate)`. Subscribing, receiving and processing together make up the raw data flow shown in the Zoom plugin's Raw Video Capture example.